**Q: Before I set up cash-flow-snapshot, what does it need connected, and what happens if I've connected nothing yet?**

The cash-flow-snapshot skill in Anthropic's Small Business plugin requires one or more of these: a ledger MCP connector (MYOB, NetSuite, QuickBooks, Xero or Zoho Books), a PayPal, Shopify, Square or Stripe MCP connector, or a file upload as a CSV fallback. It tells Claude to check which connectors are live and pull from every one of them in one batch.

With no live connector and no attached file, Claude is told to ask you either to connect a tool or to upload a CSV of income and expense data. The skill also has Claude note in the output which data sources were used, because that affects the width of the forecast's confidence bands.